A Zoom meeting can begin right away, take place at a fixed date and time, recur without a set time, or recur as a scheduled series. Each case has its own number, which goes into the `type` field when the meeting is created. As the Zoom plugin's rest-api skill tabulates them, an Instant meeting is `1`, a Scheduled meeting is `2`, a Recurring meeting with no fixed time (described as PMI meetings) is `3`, and a Recurring meeting with a fixed time is `8`.